The competitive-brief skill in Anthropic's Marketing plugin uses the term primary sources for intelligence that comes directly from the competitor. It lists seven: the website, the blog and resource center, social media profiles, product demos and free trials, webinars and events, press releases and the newsroom, and job postings. Demos and free trials are where the skill points for UX, features and the onboarding experience.